`allowedWorkspaceFolders`, the managed configuration setting that limits which folders users of Claude Desktop on third-party (3P) may attach to a session, can be left unset. In that state, users can attach folders that they have OS-level access to, which matches how standard Claude Desktop behaves. One limit remains: the Claude tab refuses protected folders. Examples of protected folders are `~/.ssh` and the app's own data folder.